**`confirm` is required for keyboard tools**

`confirm` is the approval callable passed to the constructor of a computer toolset driver (beta, Claude Python and TypeScript SDKs). It becomes mandatory once the driver implements `type`, `key` or `hold_key`. Leave it out and construction fails with a configuration error. There is one exception: the `configs` option can turn those tools off, and then the constructor accepts the driver without `confirm`. Below, `MyDesktop` is your driver class, `display` controls your desktop, and `askUser` is your own prompt function.

```typescript
const desktop = new MyDesktop(display, {
  confirm: (ctx) => askUser(`Allow the "${ctx.member}" tool?`)
});
```